**Q: Bedrock sign-in for Claude for M365: does the user's Entra token leave the machine?**

Yes. When Claude for M365 signs in through Bedrock, the add-in sends the user's Entra ID token to AWS. AWS then exchanges that token for short-lived credentials. This follows the add-in's general rule that sign-in credentials go to the services the sign-in is for.

One exception to that rule is relevant when you configure a manifest for Bedrock. Any credential written into the manifest URL's query string also goes to Anthropic's server at `pivot.claude.ai` whenever the add-in loads, and the request logs on that server record it, so keep credentials out of that query string.